**Test setup started failing after a cleanup script ran**

*Our ops script adds an expiry rule to every S3 bucket we own. Now **Test setup** fails for the Enterprise Frontier Safeguards Case bucket. Related?*

Very likely. For Enterprise Frontier Safeguards (beta on Claude Platform), a Case bucket that adds an expiry rule fails **Test setup** or a later check, and so does a bucket that lacks one of the required lifecycle rules. Don't edit this bucket's lifecycle rules directly, whether by hand or by automation, so exclude it from that script.

If what you want is longer retention for Safety Cases, Safety Notices or responses, the supported route is setting `ReviewExpiryDays` (CloudFormation) or `review_expiry_days` (Terraform) when you deploy the bucket's setup file.